To keep Claude switched off in Claude Academy past the default-on date of December 10, 2026, an Owner or Primary Owner of a Team or Enterprise organization clicks "Keep disabled" before that day. To give users access earlier, the button is "Enable now." Both come after clicking the toggle for the setting named Claude in Academy, which those two roles may change whenever they like, unless a HIPAA-ready configuration has locked it. Changes are recorded by the Compliance API.